Refreshing both the visual preview and the prompt text after a control changes takes one function call in an interactive HTML playground:

```javascript
function updateAll() {
  renderPreview(); // update the visual
  updatePrompt();  // rebuild the prompt text
}
```

All configurable values live in one object, declared as `const state = { /* all configurable values */ };`. Controls write their values there, renders read them from there, and any change triggers `updateAll()`. Anthropic's `playground` skill in the claude-plugins-official repository names this arrangement its state management pattern.